Choosing a web fetch version in the Claude Messages API depends on two optional parameters. If a request must be able to bypass cached content, it needs `use_cache`, found on `web_fetch_20260309` and `web_fetch_20260318`. If it needs `response_inclusion` as well, the type to declare is `web_fetch_20260318`, the one version with both. A request on `web_fetch_20260209` gets neither `use_cache` nor `response_inclusion`.

```json
{
  "type": "web_fetch_20260309",
  "name": "web_fetch",
  "use_cache": true
}
```